`session.status_running` opens a turn in Claude Managed Agents (beta), and it is emitted a single time for that turn. If the turn completes normally and the connection has opted in to `agent.message` previews with `event_deltas[]`, each model request then yields this sequence:

1. `span.model_request_start`
2. `event_start`
3. The `event_delta` events
4. The buffered `agent.message`
5. `span.model_request_end`